# Code review: `read_resource` in a Python MCP client

A Model Context Protocol (MCP) server exposes resources, which are pieces of data addressed by URI. The method below was submitted for the MCP client, the component that fetches them for an application that prompts Claude.

```python
async def read_resource(self, uri: str) -> Any:
    result = await self.session().read_resource(AnyUrl(uri))
    resource = result.contents[0]
    return "Answer using this document: " + resource.text
```

**The request is correct.** The method is async, takes the URI that identifies the resource, and passes it to the session as an `AnyUrl`.

**Indexing at 0 is reasonable.** The server replies with a `contents` list, and a client typically needs just the first entry. That entry contains the data plus metadata such as the MIME type, which describes the content's format.

**The MIME type is ignored.** As written, a JSON resource is handled as raw text. The method should check `resource.mimeType`, turn `application/json` content into Python objects with `json.loads`, and hand back plain text as a string.

**Prompt wording does not belong here.** The MCP client's concern is communication with the server. Deciding how to use the returned data is a matter for the application logic, so the instruction string should move there.

The revised version, with the two imports it needs for JSON parsing and URI typing:

```python
import json
from pydantic import AnyUrl

async def read_resource(self, uri: str) -> Any:
    result = await self.session().read_resource(AnyUrl(uri))
    resource = result.contents[0]

    if isinstance(resource, types.TextResourceContents):
        if resource.mimeType == "application/json":
            return json.loads(resource.text)

        return resource.text
```